Suppose an Admin on a Claude Team or Enterprise plan has invited a new member and now wants that person to become an Admin too. The invitation was within the Admin's permissions, but the role change is not. Changing roles, like inviting or removing Admins and Owners, requires an Owner or the Primary Owner.